**Where do I save a skill so my Claude Agent SDK sessions find it? One of mine is repo-specific, and another I want everywhere.**

The two most common discovery levels cover exactly that split:

- **Project skills** live in `.claude/skills/` and are available only in the current project. Put the repo-specific skill here.
- **Personal skills** live in `~/.claude/skills/` and are available across all your projects. Put the other one here.

At either level, each skill is its own directory holding a `SKILL.md` file, such as `.claude/skills/<name>/SKILL.md`.

With default `query()` options, the SDK loads both user and project sources. If you set `settingSources` (TypeScript) or `setting_sources` (Python) explicitly, include `'project'` to keep project skills and `'user'` to keep personal skills.